Creating, deleting, starting, stopping and resetting an instance each have a matching tool name in one Claude marketplace plugin, and so does setting an instance's machine type. In that order, the six tools are:

```
create_instance
delete_instance
start_instance
stop_instance
reset_instance
set_instance_machine_type
```

They belong to the Google Compute Engine plugin, which the marketplace describes as an MCP server for Google Compute Engine.